**Q: Generic names are usually more reusable, so I planned to call my Email Agent Demo action `forward-email.ts`. Good idea?**

The action-creator skill in Anthropic's Email Agent Demo says otherwise. Action files should have kebab-case names (lowercase words joined by hyphens) that reflect the user-specific operation. Its examples pair a preferred name with a generic one to avoid:

- `forward-bugs-to-engineering.ts`, not `forward-email.ts`
- `send-payment-reminder-to-acme.ts`, not `send-email.ts`
- `archive-newsletters-from-techcrunch.ts`, not `archive-emails.ts`
- `summarize-weekly-updates-from-ceo.ts`, not `summarize-emails.ts`

The rule extends past the filename. The skill marks it as important that templates be specific to the user's actual workflows, vendors, teams and processes.